**`CLAUDE_CODE_DISABLE_NONESSENTIAL_TRAFFIC` and claude.ai plugins**

Setting `CLAUDE_CODE_DISABLE_NONESSENTIAL_TRAFFIC` gives you a Claude Code terminal session that doesn't fetch feature flags from Anthropic. In any such session, plugins turned on for your claude.ai account don't sync or load. `DISABLE_TELEMETRY` and `DO_NOT_TRACK` behave differently: with only one of those set, plugins can still sync on v2.1.341 or later. That allowance ends if `ANTHROPIC_BASE_URL` also points at a host other than Anthropic's, in which case plugins don't sync.